**Where does the API key go when calling `/v1/organizations/analytics/apps/chat/projects`? And will any of our keys do?**

Send it as a bearer token in the `Authorization` header, and no, not every key qualifies. Get Chat Project Usage in the Claude API requires a key with the `read:analytics` scope, and the endpoint is offered to organizations on a Claude Enterprise plan. A request with the key in place looks like this:

```bash
curl https://api.anthropic.com/v1/organizations/analytics/apps/chat/projects \
    -H 'anthropic-version: 2026-10-21' \
    -H "Authorization: Bearer $ANTHROPIC_API_KEY"
```

The header value is the word `Bearer`, a space, then the key. Keep double quotes around that header in bash so the shell expands `$ANTHROPIC_API_KEY`.